With a bug fix ready for her data-cleaning plugin, Aisha assumes she has to fill out the whole submission again to get it to the people already using it.

She doesn't. A plugin published in Anthropic's directory stays current through her usual release process. If the submission tracks a branch, she merges to that branch, and the directory picks up the commit and checks it. If it follows a tag, she releases a new version by changing the tag: she edits **Tracked branch or tag** on the plugin's **Settings** tab in the developer portal at claude.ai/directory/manage and selects **Save**.

If her `plugin.json` sets `version`, she raises it with every release. A new version that passes is published according to the plugin's publish setting, and the listing serves the last published version until then.